Jordan Dearsley, CEO and co-founder of the voice agent platform Vapi, assessed Claude's tool use in Composer, Vapi's AI agent for building voice agents: "Claude's function-calling behavior under the kinds of agentic workloads Composer runs is meaningfully more reliable than alternatives we have tested." He added that Claude got the schema right on the first try more consistently when Composer invoked a tool to update an assistant's prompt, add a new squad member, run a simulation or pull a call log. His quoted remarks in the Vapi case study name no specific Claude model version.